**Getting answer text from LlamaIndex engines asynchronously**

Whether a question targets one filing or both, the Claude Cookbook's Python recipe SubQuestionQueryEngine (March 1, 2024, using Claude Opus 5.5) follows one pattern: await the call, then read the answer from `response.response`. Single-document LlamaIndex query engines and the multi-document `SubQuestionQueryEngine` (stored below as `sub_question_query_engine`) are both called through the async method `aquery`.

```python
response = await sub_question_query_engine.aquery(
    "Compare revenue growth of Uber and Lyft from 2020 to 2021"
)
print(response.response)
```